**Claude Code 101 and Claude Code in Action**

Claude Code 101 and Claude Code in Action are two courses on Claude Academy, at academy.claude.com. Both are free and self-paced. Administrators who deploy Claude Code for an organization can share them to help developers get started. Their addresses are academy.claude.com/courses/claude-code-101 and academy.claude.com/courses/claude-code-in-action.